A developer who wants meeting statistics, usage reports or analytics data from the Zoom REST API can find the relevant endpoints in one file of the partner-built Zoom plugin for Claude. That plugin, which helps plan, build and debug Zoom integrations, lives under `partner-built/zoom-plugin` in the anthropics/knowledge-work-plugins repository on GitHub. Inside it, the rest-api skill carries the file in question, its Reports reference, at `skills/rest-api/references/reports.md`.